Managing Agent Skills over HTTP on Claude Platform means sending requests to `/v1/skills`. That path belongs to the Skills API. A search through an existing repository may also turn up the string `skills-2025-10-02`; when it does, the code has a defined route onward, because the Skills API comes with migration steps for integrations moving from `skills-2025-10-02`.